On her first day with a subtitle-correction tool for independent filmmakers, a Go developer goes straight to the call that starts a piece of work. It asks her to name an assistant, and she has not made one yet.

The order in Claude Managed Agents is fixed: a session needs an agent that already exists, so `client.Beta.Agents.New()` is the required first step. The agent is where `Model`, `System` and `Tools` are set.

```go
agent, err := client.Beta.Agents.New(ctx, anthropic.BetaAgentNewParams{
    Name: "Subtitle Fixer",
    Model: anthropic.BetaManagedAgentsModelConfigParams{
        ID: "claude-opus-5-6",
    },
    System: anthropic.String("You correct timing and spelling in subtitles."),
})
if err != nil {
    panic(err)
}
```

With `agent.ID` saved, she can call `client.Beta.Sessions.New` for each film. The agent persists, so the first step happens once in setup and is not repeated per upload.